**I've read several MCP security proposals and each one seems to picture the attack surface differently. Is anyone working on a common model?**

Yes, threat modeling is part of the scope of the Model Context Protocol (MCP) Security Interest Group. The group develops and maintains a shared, layered view of MCP attack surfaces. That view spans five areas:

- admission and identity
- caller governance
- runtime behavior
- interception and enforcement
- auditability

The purpose is the one you're after: giving individual proposals a common frame of reference. If you're drafting a security proposal for MCP and want to discuss where it sits in that layered view, the group's `#security-ig` channel on the MCP Contributors Discord is open to anyone.